**Q: Neither subprocess pipes nor HTTP fit our setup. Are we stuck, or can MCP run over a channel of our own?**

You can use your own. The Model Context Protocol (MCP), revision 2026-07-28, is transport-agnostic, and clients and servers MAY implement custom transport mechanisms beyond stdio and Streamable HTTP to suit their specific needs. The condition on the channel is that it supports bidirectional message exchange; any communication channel with that property can carry MCP. The freedom covers the delivery mechanism only. A custom transport MUST still preserve the JSON-RPC message format, MCP's message patterns and the per-request metadata model.